The chronology skill in the litigation-legal plugin of Anthropic's anthropics/claude-for-legal repository has two modes, `--matter` and `--documents`, and chooses its default from the user's `## Role` in the plugin's CLAUDE.md. A flag overrides that default for a single run. When the role is `solo` or `other`, the skill defaults to `--matter` but mentions both modes on the first run and lets the user pick. Either mode yields the same output structure: a timeline, 🔴/🟡/⚪ significance tags, gaps and a statement-of-facts (SoF) variant. They differ in source profile and significance frame.